The status and fallbacks of a patent docket system, trademark office connectors, Slack and document storage are tracked in the part of the IP Counsel plugin's profile called Integrations. Matter workspaces with their matter IDs and family IDs, the docket feed and the invention intake form are tracked in the part called Workflow. To see or change either part without repeating setup, a user runs `/ip-legal:customize`, a skill in the ip-legal plugin of Anthropic's claude-for-legal GitHub repository.